**My webhook in the Vercel sandbox quickstart takes around 20 seconds to respond. Is something broken, and can I make it faster?**

That delay is expected. In the Vercel self-hosted sandbox quickstart (anthropics/claude-quickstarts), the function runs `Sandbox.create()`, `writeFiles()` and `npm install` before it responds, and those steps take 15 to 25 seconds. The runner itself, `runner/runner.mjs`, is started detached. To cut about 10 seconds from cold start, bundle `runner/runner.mjs` with esbuild and upload the bundle to the sandbox. For reference, the quickstart's `vercel.json` gives the function `maxDuration: 60`.